**Passing the domain check is not enough**

A URL may be on a permitted domain and acceptable under the organization's Claude Console settings, and still not be opened. If the address has not shown up earlier in the session, the fetch tool leaves it alone. Prior appearance in the session is a requirement stacked on the domain list and the Console settings. In Claude Managed Agents (beta), this behavior belongs to `web_fetch`, which runs on Anthropic's servers.